Abo Fles Pane, a companion plugin to the Abo Fles plugin, puts a pane beside the chat. According to its Claude marketplace listing, the pane shows five things: what to do next, what is running, where the user left off, what every agent cost, and the user's part of the weekly limit. The listing adds that the pane includes an editor for every setting. The plugin needs the Abo Fles plugin.